Anthropic Sandbox Runtime (`srt`), a tool that restricts the filesystem and network access of processes at the OS level, is designed around a secure-by-default philosophy. The design is tailored for common developer use cases. A sandboxed process begins with minimal access, and the person running it explicitly opens only the holes that are needed. The README phrases this as "you explicitly poke only the holes you need."